Working in auto mode, a backend developer named Omar invokes a skill whose setup command has no permission rule allowing it. He braces for the abort he has seen in other sessions, but the skill loads, and it carries a note asking Claude to run the command itself.

Claude Code handles injected commands, the `` !`<command>` `` lines that normally run before Claude sees a skill, differently in auto mode. A command that would otherwise need approval doesn't abort the invocation. Instead the skill loads with an instruction telling Claude to run the command first, and Claude's own call passes through auto mode's usual checks.

Omar should know the two cases where the invocation still aborts: a forked skill (`context: fork`, which runs in a subagent) that sets `agent`, and a session in which Claude lacks the shell tool that runs injected commands.